Someone holding AWS credentials in the shell variables `AWS_ACCESS_KEY_ID`, `AWS_SECRET_ACCESS_KEY` and `AWS_SESSION_TOKEN`, with `AWS_REGION` also set, can fetch their Claude Managed Agents from Amazon Bedrock in a single curl command. Curl signs the request using AWS SigV4, and the command adds the `anthropic-version` and `anthropic-beta` headers. The target is the beta List Agents endpoint, `GET /anthropic/v1/agents`.

```bash
curl https://bedrock.$AWS_REGION.amazonaws.com/anthropic/v1/agents \
    -H 'anthropic-version: 2026-10-21' \
    -H 'anthropic-beta: managed-agents-2026-04-01' \
    --aws-sigv4 "aws:amz:$AWS_REGION:bedrock" \
    --user "$AWS_ACCESS_KEY_ID:$AWS_SECRET_ACCESS_KEY" \
    -H "x-amz-security-token: $AWS_SESSION_TOKEN"
```